Five Liquid tags, `{% query %}`, `{% cache %}`, `{% component %}`, `{% paginate %}` and `{% update %}`, are named together with search pages and the exact attributes of Drops as topics for anyone writing template logic or reading record data on StoreConnect. The skill that brings them together is `storeconnect-liquid`, found in the StoreConnect Agent Skills plugin on the Claude marketplace.